**Q: Once I tell the TRES skill "proceed to upload", my exchange accounts get created immediately, don't they?**

Not yet. The `tres-wallets-upload` skill in the TRES Finance plugin for Claude Code puts a final review, step EX-5, between that choice and the creation of anything in Tres Finance. Claude is told to present a plain-text summary of all queued exchange accounts, like this:

```
Ready to connect the following exchange accounts to Tres Finance:

1. My Binance Account (BINANCE_EXCHANGE)
2. Kraken Main (KRAKEN)

Shall I proceed?
```

The skill then has Claude wait for explicit user confirmation, such as "yes", "confirm" or "go ahead". Only after that does step EX-6 create the accounts.